**Question:** To get rid of a setup-created CA on a Claude Enterprise MCP tunnel, do I delete the whole `mcp-tunnel` Secret, or the whole `data/` folder on Compose?

**Answer:** Neither; you remove only the certificate authority (CA) entries. On Helm, a patch sets four keys of the Secret to null:

```bash
kubectl -n mcp-tunnel patch secret mcp-tunnel \
  -p '{"data":{"ca.crt":null,"ca.key":null,"ca-pending.crt":null,"ca-pending.key":null}}'
```

On Docker Compose, two files go, from the deployment directory on the first host:

```bash
sudo rm data/ca.crt data/ca.key
```

Both forms are irreversible, and the server certificate can't be renewed until setup passes. Confirm that the tunnel has room for a new CA before you delete, and run setup immediately after. Use your install's name if it isn't `mcp-tunnel`.